`aws ecs update-service` with `--desired-count 0` is the temporary cleanup command for the Claude Code Agent deployment in Anthropic's archived riv2025-long-horizon-coding-agent-demo repository. The ECS service is normally an always-on container with a desired count of 1. Scaling it down to zero stops spending on compute while keeping the data. `<ClusterName>` and `<ServiceName>` are placeholders for the ECS cluster and service.

```bash
# Scale down to 0 (stop spending on compute)
aws ecs update-service \
  --cluster <ClusterName> \
  --service <ServiceName> \
  --desired-count 0
```